**Pull request review: "Add a custom instructions field to the meeting recap"**

*Context: the recap runs on Claude and is offered with Enterprise Frontier Safeguards (EFS). It is currently classified as non-promptable, meaning the product reliably limits the instructions to Claude, the output, or both.*

**Author's description.** A new text box lets users say what they want done with the transcript. The text is passed to Claude under our existing system prompt.

**Comment 1 (blocking).** Today's classification rests on the input side. Our end customers, the people who use the product, supply a transcript and click a button. We are the only ones writing instructions, so the instructions count as limited. A custom instructions field is one of the changes that calls for classifying the offering again, and that has to happen before the change is made. The same goes for a chat box, an API, or a new kind of accepted content such as links or file uploads.

**Author.** The system prompt still tells Claude to produce summaries only. Isn't that our limit?

**Comment 2.** It isn't enough. Once end customers can type their own requests, the instructions are open-ended, with or without our system prompt. Non-promptable status needs guardrails in the product.

**Author.** What decides the new classification, then?

**Comment 3.** Two questions. Can end customers tell Claude what to do in their own words? With this field, yes. Can they get back whatever they ask for? If that is also yes, the recap becomes promptable. It stays non-promptable only if the answer is no and our product enforces that no.

**Status:** changes requested. Hold the merge until the recap has been classified again.